An alert that fires ten minutes after an upload, because the investigation still reads `open`, is checking too early. In Enterprise Frontier Safeguards (beta), give Anthropic a day to pick up the response file in which your team reports its findings on a Safety Case, a set of messages flagged for your investigation. The lag has a simple cause: Anthropic collects these files through a scheduled check of the `review-responses/` prefix in your Case bucket, not through an immediate read.